A host application whose OAuth callback handler reads only `code` from the redirect URI can find its Model Context Protocol (MCP) authorization flows rejected. This happens when the authorization server's metadata contains `authorization_response_iss_parameter_supported: true` and the handler never gives the MCP SDK the `iss` value, which names the issuing server. The fix is to pull `iss` out of the redirect URI together with `code` and forward it to the SDK. SEP-2468 (created 2026-03-25) identifies this as the behavioral change that client-side issuer validation introduces.